**Limiting how long a pre-warmed Claude Code process may take to initialize**

By default, the TypeScript Agent SDK waits 60 seconds (`60000` milliseconds) for a pre-warmed Claude Code subprocess to initialize, then rejects the promise with a timeout error. From v0.3.304, slow SessionStart and Setup command hooks can extend that default, but not a limit you set yourself. The setting for this wait is `initializeTimeoutMs`, an optional number passed to `startup()` next to `options`, which matches the `options` parameter of `query()`. The function returns `Promise<WarmQuery>`.

```typescript
import { startup } from "@anthropic-ai/claude-agent-sdk";

const warm = await startup({
  options: { maxTurns: 3 },
  initializeTimeoutMs: 30000,
});
```